`client.messages().create(params)` sends a message request to the Claude API in the Anthropic Java SDK and returns a `Message`. Its argument is a `MessageCreateParams` built with a model id, a `maxTokens` value written as a `long`, and a user message. Both types come from `com.anthropic.models.messages`, the non-beta package. This request goes to Claude Opus 5.6 through an existing `AnthropicClient` named `client`:

```java
import com.anthropic.models.messages.MessageCreateParams;
import com.anthropic.models.messages.Message;

MessageCreateParams params = MessageCreateParams.builder()
    .model("claude-opus-5-6")
    .maxTokens(16000L)
    .addUserMessage("What is the capital of France?")
    .build();

Message response = client.messages().create(params);
```